# Claude Science messages and errors: questions and answers

These four answers cover Claude Science (beta) when code runs outside the cloud, either on the computer where you use the Claude desktop app or on your own compute, such as a server, lab machine, or cluster that you connected.

**A notice above the message box says "Can't reach" and names my computer. What do I check?**
Check three things about that computer: whether it's awake, whether it's online, and whether the Claude desktop app is open on it. A firewall or VPN is another possible block. Once you've checked, select **Try again**.

**My analysis ended with `failed: oom`. Now what?**
That text, like **Out of memory**, means that code in the virtual machine on your own computer ran out of memory. Increase the memory limit first, then ask Claude to try again.

**Claude says this chat can't use my lab machine. How do I get access to it?**
Open claude.ai in your browser and start a new chat there. The same fix applies to a connected server or cluster.

**R stopped with `SSL connect error` on my connected machine. What causes that?**
The site that R contacted may rely on outdated encryption, and updating it is a task for that site's admin. While you wait, have Claude fetch the file using R's `curl` package with two options changed:

```text
Download the file with R's curl package, with ssl_cipher_list
and ssl_ec_curves set to "DEFAULT".
```

Both options, `ssl_cipher_list` and `ssl_ec_curves`, take the same value, `"DEFAULT"`.